Settings in the minimal Java flow for Claude Managed Agents (beta) fall into two groups, split by the request that carries them. The environment to use, the enabling of async tools and the session's title are given when the session starts, through `.environmentId(...)`, `.asyncTools(...)` and `.title(...)` on `SessionCreateParams`. The permission policy and the on/off state of `web_fetch` and `web_search` come earlier, at agent creation. They go into `.defaultConfig(...)` and `.addConfig(...)` on the toolset that `AgentCreateParams` receives through `.addTool(...)`.